An internal approvals bot at a logistics company drives Claude Code through `claude -p` and holds tool calls until a dispatcher answers in chat. Its maintainer, Tomasz, notices that occasionally he asks Claude Code to hold a call, yet nothing is left waiting.

The bot holds calls with a `PreToolUse` hook that returns `"defer"`, the decision that lets a calling process pause Claude at a tool call and resume later. One exception explains what Tomasz sees. If Claude Code retries a response without streaming, it refuses every call the hook deferred and tells Claude to make each one again, so none stays pending. His bot should check the result for `deferred_tool_use` instead of assuming that a `"defer"` always leaves a call waiting.

The version matters here. Before Claude Code v2.1.349, calls deferred in a non-streaming retry went through the normal permission flow.